Files from other matters stay unread unless `Cross-matter context` is set to `on`, and takedown outputs are written either to `takedown/<slug>/` at practice level or to the active matter's own folder:

```
~/.claude/plugins/config/claude-for-legal/ip-legal/matters/<matter-slug>/takedown/<slug>/
```

When matter workspaces are switched on and none is active, the user is asked to say `practice-level` or run `/ip-legal:matter-workspace switch <slug>`. When `## Matter workspaces` shows `Enabled` as `✗`, which is the in-house default, the matter machinery is skipped. These rules govern `/ip-legal:takedown` in the ip-legal plugin of Anthropic's claude-for-legal repository.